# Decision guide: a Claude Code install stopped with "Failed to ..."

Several Claude Code install messages begin with `Failed to` and report that something couldn't be retrieved from `downloads.claude.ai`. The headline says what was being fetched, and a more specific error tells you what to fix.

## `Failed to fetch version from downloads.claude.ai`

Read to the end of the message, where the reason appears. A certificate error such as `unable to verify the first certificate` is handled as a TLS or SSL connection problem. Any other reason calls for checking your network connectivity.

## `Failed to get latest version`, `Failed to get manifest`, `Failed to download binary`

These three come from the Windows install script, which stopped while getting the version number, the manifest or the binary. Where the specific error shows up depends on your shell. In PowerShell it follows the first colon of the message. In CMD it is in the `curl` line printed above the message.

| Specific error | Headline | Action |
| :- | :- | :- |
| `The process cannot access the file` | Any of the three | Clear the Claude Code downloads folder, then install again |
| TLS or certificate error, such as `SSL/TLS secure channel` or `schannel` | Any of the three | Apply the TLS/SSL fixes, then install again |
| Anything else | `Failed to get latest version` | Run a network connectivity check, fix what it shows, then install again |
| Anything else | `Failed to get manifest` or `Failed to download binary` | Run the install command again |

The TLS/SSL fixes on Windows include enabling TLS 1.2 in Windows PowerShell 5.1 and having IT add a TLS-inspecting proxy's CA certificate to the Windows certificate store. Report the problem if the same specific error returns.